A developer who has already let Claude control a whole desktop is moving to a project that takes place only on websites. He asks what extra commands a browser-focused example would give him.

The browser tool in `browser-use-demo`, part of Anthropic's claude-quickstarts repository, has seven web-specific actions that are not available in computer use, which provides general desktop control for any application. They are `navigate`, `read_page`, `get_page_text`, `find`, `form_input`, `scroll_to` and `execute_js`.

These exist because the demo is optimized for web automation and works with the DOM, the structure of a page's elements. They open URLs and move through history, return the DOM tree, extract page text, search and highlight text, set form values, scroll an element into view and run JavaScript. He can read how each is implemented in `browser_use_demo/tools/browser.py`.